**`--format explore` and its controls**

`--format explore` explicitly requests the interactive explorer, the fold-and-search terminal interface that `ant`, the Claude API's command-line tool, provides for large responses.

```bash
ant models list --format explore
```

Inside it, the arrow keys expand and collapse nodes, `/` starts a search, and `q` exits. The flag is often unnecessary: list and retrieve commands already open the explorer by default when they are connected to a terminal.